**The `.claude/plugin-name.local.md` Settings Pattern in Two Production Plugins**

A Claude Code plugin can keep its settings in a file named `.claude/plugin-name.local.md`. The file is markdown with two parts. YAML frontmatter, the block of `key: value` lines between two `---` markers, holds configuration. The markdown body below it holds free text such as a task or a prompt. The plugin-settings skill of the plugin-dev toolkit, in the GitHub repository anthropics/claude-plugins-official, includes a reference file, `real-world-examples.md`, that analyzes how two production plugins use this pattern: multi-agent-swarm and ralph-loop.

The multi-agent-swarm plugin uses `.claude/multi-agent-swarm.local.md`. Its frontmatter has seven fields: `agent_name`, `task_number`, `pr_number`, `coordinator_session`, `enabled`, `dependencies` (a list) and `additional_instructions`. The body is the agent's task assignment, which in the sample file covers requirements, success criteria and coordination notes.

The ralph-loop plugin uses `.claude/ralph-loop.local.md`. Four fields make up its frontmatter, and its body is the prompt that goes back to Claude on each loop:

```markdown
---
iteration: 1
max_iterations: 10
completion_promise: "All tests passing and build successful"
started_at: "2025-01-15T14:30:00Z"
---

Fix all the linting errors in the project.
Make sure tests pass after each fix.
Document any changes needed in CLAUDE.md.
```

Although the fields differ, the hook scripts of both plugins separate the frontmatter with the same bash command. It prints the lines between the `---` markers and leaves the markers out. In ralph-loop it reads:

```bash
FRONTMATTER=$(sed -n '/^---$/,/^---$/{ /^---$/d; p; }' "$RALPH_STATE_FILE")
```

The multi-agent-swarm script runs the same expression on `"$SWARM_STATE_FILE"`.